"Code execution" is the risk indicator that flags scripts bundled in an Agent Skill's directory. Enterprise reviewers applying the risk tier assessment, which grades each Skill's risks before deployment is approved, look for files matching these patterns:

```
*.py
*.sh
*.js
```

The concern level assigned to this indicator is High. The stated reason is that such scripts run with full environment access.